Sending a message and only then starting to listen leaves a gap in Claude Managed Agents: anything the session emits between the send and the opening of its event stream is not delivered on that stream. Reversing the order closes the gap. In the Python SDK, enter `client.beta.sessions.events.stream(session_id=session.id)` first, call `client.beta.sessions.events.send` from inside that `with` block, and then iterate over the events. This ordering is called stream-first.